**Q: What makes the claude-for-legal worker-classification skill escalate a proposed engagement?**

Any one of five built-in triggers does it in this skill from Anthropic's employment-legal plugin. First, the jurisdiction uses a strict test and the work is core to the company's business, in which case the instruction is not to proceed without counsel review. Second, the config notes a prior misclassification settlement or audit, which brings heightened scrutiny. Third, the worker will supervise employees or have significant budget authority. Fourth, the engagement is expected to exceed 12 months with no clear project endpoint. Fifth, a contested prong's outcome would change the classification. Team-specific triggers also apply when they are recorded in `~/.claude/plugins/config/claude-for-legal/employment-legal/CLAUDE.md`.